A government affairs coordinator with no law degree tries to mark a proposed rule as one that his company will comment on, and he is asked a question before anything is logged. This is the consequential-action gate in the `comments` skill of the regulatory-legal plugin, from Anthropic's claude-for-legal repository. Before logging a "filing" decision, and always before producing a comment letter or regulator-response draft for submission, the skill tells Claude to read `## Who's using this` in the plugin's `CLAUDE.md`. If the Role there is Non-lawyer, Claude is to ask whether he has reviewed the matter with an attorney. Without an explicit yes, Claude is told not to log the "filing" decision or produce a submission-ready draft. Tracking views, deadline reminders and "not-filing / waived" decisions do not require the gate.